# Practice problems: onboarding customers to Enterprise Frontier Safeguards

Each problem concerns a platform that offers Claude and requests Enterprise Frontier Safeguards (EFS) approval for its customers' user profiles.

**1. A teammate with the Developer role wants to mark a customer in the Claude Console. Is that the right route?**
No. Console marking is done as an Organization Admin. The Developer role or higher is the requirement for the credential used in API onboarding calls, which must come from the organization that carries the customers' traffic. The organization must already be set up to offer EFS.

**2. An admin matched a customer against an older eligibility list, then turned on EFS eligible at platform.claude.com/user-profiles and accepted the defaults. What was missed?**
The **Eligibility list version** control. It preselects the newest version, so the older one had to be chosen. The other way in on that page is **Add user profile**.

**3. Customer A left. Can customer B take over A's marked profile?**
No. A mark covers one customer only. B gets a profile of their own, or two if B serves Claude to their own customers, and the ID is stored with B's customer record.

**4. A profile was changed 12 days ago and another change is requested. Go ahead?**
Not yet. A profile shouldn't change, and the ceiling is one change in any 30-day period.

**5. A directly contracted customer isn't on the list. What now?**
Ask the Anthropic account team, and treat the customer as one without EFS until Anthropic approves.

**6. `programs.efs.status` has read `pending` on several checks. What should happen?**
Anthropic hasn't decided, so the customer's requests stay out of the workspace with EFS on. A lasting `pending` points to the fix for a mark made under the zero data retention (ZDR) terms.